An agent built with Claude Managed Agents may pull in long pages while it works, since web fetch is enabled by default in the agent toolset. A developer who wants to limit how much fetched text reaches the agent's context can do so on the toolset's `web_fetch` entry, which accepts `max_content_tokens`. The parameter carries the same name on the web fetch tool in the Messages API. Its cap is approximate and leaves PDFs and other binary content untouched.